**Two things about connectors in Claude Desktop on Claude for Government: where are the ones IT set up, and why didn't the connector bundled in my plugin connect?**

Connectors provided by your administrators are listed under **Plugins > Connectors** in Claude Desktop. That is where to look for what IT configured.

The bundled one is a different case. A plugin is allowed to declare connectors of its own, but declaring them doesn't mean they will connect. Whether they do is determined by the settings your administrators choose for your Claude for Government organization. So a plugin can be installed and turned on while its own connector stays unconnected.